# Questions and answers on governance of the MCP Registry Working Group

The MCP Registry Working Group (WG) builds and maintains the official catalog of publicly available Model Context Protocol (MCP) servers.

**Who leads the group?**
Radoslav Dimitrov of Stacklok. On 2026-07-30, Tadas Antanavicius of PulseMCP stepped down as Lead and remained a WG Member, which left Dimitrov as sole Lead.

**Where does its work get discussed?**
The group uses the `#registry-dev` channel on Discord. It also meets every week for a 30-minute working session that covers technical discussion, triage, and proposal review.

**Can the group settle technical design on its own?**
Yes, when the design lies within its scope. WG consensus decides those questions.

**Is consensus enough to change a spec?**
No. An additive spec change needs WG consensus first and Core Maintainer approval afterward. A breaking or fundamental change follows the same path and needs wider review as well.

**Would the group take up a change to how the MCP protocol behaves at runtime?**
It would not. The Core Maintainers and other working groups own the runtime-related aspects of the MCP protocol specification, and those aspects are excluded from the Registry WG's scope.

**Could the members vote to take on an excluded area?**
A decision by the members alone would not be sufficient, because expanding the group's scope requires Core Maintainer approval.